Five moments produce usage counts: a plugin command being typed, the end of a turn in which the counts changed, a failed tool call or model call, an error raised by one of the plugin's own scripts, and the start of a session (once for each plugin version on each machine). A separate small hook covers each of these moments, and together the five make up the telemetry of the Code Modernization plugin for Claude Code.